**Where S3 content can be placed in a Bedrock agent sandbox**

A location like `/mnt/workspace/input.csv` is valid for a copied S3 file (`s3_object`), whose location is the full path with the file name. A mounted S3 folder (`s3_mount`) is barred from `/mnt/workspace` and everything below it, and neither type may take `/mnt/workspace` itself. Both locations start with `/mnt/`, contain only letters, digits, `.`, `_`, `-` and `/`, end without a `/`, and have no empty, "." or ".." segment. Segments hold up to 255 characters and the whole up to 1024. Claude Managed Agents on Amazon Bedrock (beta) calls this field `mount_path`.